Downloading what an artifact version contains, for compliance purposes, is done in Anthropic's Compliance API with a GET request ending in `/content`. If only the version's metadata is wanted, the same path without that suffix supplies it and omits the content body. The identifier in both URLs is `{artifact_version_id}`, which names a specific version of an artifact:

```http
# Download artifact content
GET /v1/compliance/apps/artifacts/{artifact_version_id}/content

# Get artifact metadata
GET /v1/compliance/apps/artifacts/{artifact_version_id}
```